Searching Claude's sentences for the word "done" is how a candle maker's script decides to stop updating prices in a desktop catalog program. It quits early whenever Claude remarks that one product is done while others remain.

The computer use tool (`computer_toolset_20260801`) on the Claude API provides a firmer signal. In the agent loop, the repeated exchange of Claude's action requests and the application's results, each response says what comes next. A `stop_reason` of `tool_use` means the response holds member calls, such as `left_click` or `screenshot`, which the script must run in order and answer with `tool_result` blocks before calling the API again. When `claude-opus-5-6` determines that no more actions are needed, it returns a text response to the user instead.

Text alone is not the test, since a `tool_use` response can also include a `text` block describing the plan.